The Claude Messages API supports fourteen models outside the Claude 4 series:

- Opus: `claude-opus-5`, `claude-opus-5-5`, `claude-opus-5-6`
- Sonnet: `claude-sonnet-5`, `claude-sonnet-5-5`, `claude-sonnet-5-6`
- Haiku: `claude-haiku-5-5`
- Fable: `claude-fable-5`, `claude-fable-5-1`, `claude-fable-5-2`
- Mythos: `claude-mythos-5`, `claude-mythos-5-1`, `claude-mythos-5-2`, `claude-mythos-preview`

A request selects one of them by putting its ID in the `model` parameter, as in `model="claude-opus-5-6"` in the Python SDK.